A typo may be all that stands between Claude and a language school's lesson-plan server. The deployment starts, but each tool call fails, and the developer finds `refused inner TLS handshake` in one of the logs.

The proxy of an MCP tunnel in Claude Enterprise writes this message, and the same log line carries a `tunnel_domain` value. Each tunnel has its own domain, shown on the tunnel's page, which an Owner opens from **Organization settings > Tunnels** in claude.ai.

The developer compares `tunnel_domain` from the log line with that page. If the two differ, he follows the procedure to correct the wrong tunnel domain or ID. The relevant settings are `tunnel.domain` and `tunnel.id` on Helm, and `TUNNEL_DOMAIN` and `TUNNEL_ID` in `.env` on Docker Compose.